# Questions before building a Model Context Protocol server in Ruby

**Which versions does the weather tutorial expect?**
In its 2026-07-28 version, the "Build an MCP server" tutorial for the Model Context Protocol (MCP) asks for at least Ruby 3.4 and at least version 1.6.0 of the Ruby MCP SDK. Running `ruby --version` shows which Ruby is installed.

**Is setup different on Windows?**
Only in how the server file is created. Every platform starts with `mkdir weather` and `cd weather`, generates a Gemfile with `bundle init`, and pulls in the SDK with `bundle add mcp`. After that, macOS and Linux users run `touch weather.rb`, while Windows PowerShell users run `new-item weather.rb`.

**Can the server print its logs to the terminal's standard output?**
That depends on the transport. For an HTTP-based MCP server, logging to standard output (stdout) is safe, since it does not interfere with HTTP responses. The prohibition covers STDIO-based servers, which communicate over standard input and output; there, writing to stdout corrupts the JSON-RPC messages.

**Will the user have to approve every call to a tool that only reads data?**
Not necessarily. Annotations are hints attached to a tool, and they can tell the host application that the tool only reads data and that the data comes from an outside service. With that information a host can, for example, skip the confirmation for each call.

**Does a read-only annotation prove that a tool is harmless?**
No. Annotations are hints, not guarantees. A host should depend on them only for servers that it trusts.